**`{"type": "adaptive"}` belongs on both requests**

`{"type": "adaptive"}` as the `thinking` value keeps thinking on when your own retry lands on Claude Opus 4.8, which runs without thinking if the field is missing.

```json
"thinking": {"type": "adaptive"}
```

Include it on the original Claude API request as well as on the retry. Adding it to the retry alone fails the match of a credit token, the token that redeems fallback credit after a refusal.